Teams that run a sandbox worker with the `ant beta:worker` command, or with the SDK worker helpers, can't reuse that setup on Claude Models on Google Cloud (Anthropic managed), since the platform supports neither one. Hosting a sandbox there is still possible, in beta. The project plan needs to include writing a worker, and the API surface that custom worker talks to is the Environments Work endpoints.